`BetaTool` is the type of the `Definition` property on a `BetaRunnableTool`, the tool object of the beta tool runner in the Claude API's C# SDK. It carries `Name`, `Description` and an `InputSchema` made of `Properties` (a `Dictionary<string, JsonElement>`) and `Required`. Passing the tool to `ToolRunner` creates the runner, and `RunUntilDoneAsync()` runs it to the end. `CallExternalWeatherService` is your own method.

```csharp
var getWeatherTool = new BetaRunnableTool
{
    Name = "get_weather",
    Definition = new BetaTool
    {
        Name = "get_weather",
        Description = "Get the current weather in a given location.",
        InputSchema = new InputSchema
        {
            Properties = new Dictionary<string, JsonElement>
            {
                ["location"] = JsonSerializer.SerializeToElement(new { type = "string" }),
            },
            Required = ["location"],
        },
    },
    Run = async (toolUse, cancellationToken) =>
        await CallExternalWeatherService(toolUse.Input["location"].GetString()!, cancellationToken),
};

var runner = client.Beta.Messages.ToolRunner(
    new MessageCreateParams
    {
        Model = Model.ClaudeOpus5_6,
        MaxTokens = 1024,
        Messages = [new BetaUserMessageParam { Content = "What's the weather in Boston?" }],
    },
    [getWeatherTool]
);
Console.WriteLine(await runner.RunUntilDoneAsync());
```